**Citations versus prompt-based citation techniques**

The citations feature of the Claude API is an alternative to prompt-based citation techniques, in which the prompt itself asks Claude to show where its information came from. One advantage of the feature concerns cost. Prompt-based approaches often require Claude to write out full quotes from the document it intends to cite, and those quotes increase output tokens and therefore the price of the request. Citations, which all current Claude models support, return the references as structured data alongside the answer text.